To inspect claims in a token provider setup for Claude API Workload Identity Federation, request a JWT-SVID for the Anthropic audience, take the segment after the first dot, pad it and base64-decode it. Set `SPIFFE_ENDPOINT_SOCKET` beforehand, and note that Idira Secure Workload Access withholds the token from any debug container or host shell outside the node group's policy. In Python, py-spiffe's `JwtSource` handles the fetch:

```python
import base64, json
from spiffe import JwtSource

with JwtSource() as source:
    svid = source.fetch_svid(audience={"https://api.anthropic.com"})
payload = svid.token.split(".")[1]
claims = json.loads(base64.urlsafe_b64decode(payload + "=" * (-len(payload) % 4)))
print("iss:", claims["iss"])
print("aud:", claims["aud"])
print("lifetime (seconds):", claims["exp"] - claims["iat"])
```